A developer messages Hannah on the internal support desk to say that something he sent to Claude at work was blocked, and he cannot say why. Her organization uses Inference hooks, in which its own endpoint inspects requests and answers allow or deny. The Compliance API activity feed in the Claude API confirms whether a denial happened:

```
GET /v1/compliance/activities?activity_types[]=inference_hooks_request_denied
```

An `inference_hooks_request_denied` activity records that inspection denied a request and that the request was blocked. The optional `surface` names the product surface it came from, for example `"claude-ai"` or `"claude-code"`. The optional `conversation_id` identifies the conversation the request belonged to, when available. Its format depends on `surface`, so Hannah reads `surface` first and does not expect identifiers from different surfaces to look alike.